**Q: I'd assume any large language model that can hold a conversation would have worked equally well for Zapia's Latin American users. Was that BrainLogic's experience?**

No. Localization was a crucial requirement for Zapia, BrainLogic's AI assistant for Latin American consumers, and general conversational ability wasn't enough. Anthropic's case study says other large language models could engage in general conversations but lacked Claude's nuanced understanding of Latin American cultures, dialects and commerce norms. BrainLogic CTO Nicolás Loeff described the difference this way: "Claude understands the particularities of each region and speaks differently to a user in Uruguay versus Colombia."